Claude for Teachers provides a FERPA-configured setting in which student data can be processed. That setting does not itself grant permission. The policies of the school or district, not Anthropic, determine whether identifiable student information may be used and how. A teacher on an individual account who has not been authorized by the school or district to make that decision should keep identifiable student information out of Claude for Teachers.